**Do I need to write a custom attribute mapping for Claude's OpenTelemetry spans?**

*I assumed every LLM vendor invents its own attribute names, so I've set aside time to build a translation layer.*

Check your observability platform first, because you may not need that layer. Spans are the individual steps in an OpenTelemetry trace, such as a model request or a tool use. The spans that come from the Claude API and from the Anthropic SDK use attributes from the GenAI semantic conventions. A platform that supports those conventions can recognize the spans with no extra setup. The condition is on the platform's side: the automatic recognition applies to platforms that support the GenAI semantic conventions, so confirm that yours does.